**Looking up an organization's invitations in the Claude API**

Reading invitations through Anthropic's Claude API can be done in two ways. To see the invites that belong to the organization, a caller sends GET to `/v1/organizations/invites`, the endpoint called List Invites. When the ID of one invite is already known, a GET to `/v1/organizations/invites/{invite_id}` retrieves that invite alone, and this second endpoint is named Get Invite.